**Which Claude Console spend limits can be removed by API**

Organization-wide limits and workspace limits are the two kinds of spend limit that a Claude Console organization can remove through the Claude API, and that ability is in an early access preview. The `usage_tier` limit is the exception and cannot be removed this way. The operation involved is the beta endpoint Delete Spend Limit, which is called with `DELETE /v1/organizations/spend_limits/{spend_limit_id}` and the ID of the limit in the path.